**Three cases a progress tracker must survive**

Code that follows a Claude Managed Agents (beta) workflow run, an execution of an agent-written program, needs to tolerate two stages open at once, a stage that was never declared, and a declared stage that is skipped even though the run completes. Sequential, in-order, once-only execution is what happens, yet the API makes no promise of it. The tracker can count on every stage that began being closed ahead of `workflow_run.status_ended`. These stages are phases, declared in the `phases` list.